**Custom templates in Claude smart reports**

A custom template stores the questions and custom insights you set up for a smart report so that future reports can use them again. Custom insights are questions Claude answers for every analyzed session, with the answers counted in the report. To make a template, click "Save as template" under **Report template**. Smart reports are available on Claude Enterprise plans once the organization turns them on.